**Web search is a server tool**

Web search in the Messages API belongs to the category of server tools, which means that it runs on Anthropic's infrastructure rather than in the developer's application. Two pieces of work therefore drop away. The developer writes no handler (code that executes the tool call), and the developer sends no `tool_result` back to the API. Setup consists of one entry in the request's `tools` list, after which the searches are carried out on Anthropic's side.